"It has the top rating, so it must support everything," Lena told her product team after picking a Model Context Protocol (MCP) library. A week later she could not find MCP Apps support in it and started drafting a complaint that the rating was wrong.

The rating can still be right. In the MCP SDK tier system, which ranks SDKs from Tier 1 (Fully Supported) to Tier 3 (Experimental), experimental features and protocol extensions are not required for any tier. Tasks and MCP Apps are examples of what falls outside the requirements. A Tier 1 SDK must implement every non-experimental feature, including optional capabilities such as sampling and elicitation, but the obligation doesn't extend to experimental features or extensions.

Because Lena's product needs MCP Apps, she has to check the SDK for that support directly instead of inferring it from the tier.